**Runbook: turning off dynamic workflows without breaking agents**

This procedure is for a self-hosted Claude Managed Agents server. Dynamic workflows (beta) let an agent write a script that starts many agents, which the server executes as a background workflow run. Order matters here: with the feature off, no session can be started with an agent that still has workflows, so the agents are fixed first.

1. **Update the agents.** List your agents and pick out those whose multiagent type is `multiagent_20261001`. Ask each owner to turn workflows off in that agent's workflow settings.

2. **Move users to the new versions.** A scheduled deployment or a client may still use an earlier version of one of those agents. Ask whoever created it to switch to the new version.

3. **Change the server.** Put the following in the settings file, not in `.env`, and apply the change:

   ```yaml
   workflows:
     enabled: false
   ```

4. **Confirm.** Attempt to create an agent with this multiagent configuration:

   ```json
   { "type": "multiagent_20261001", "workflows": { "type": "enabled" } }
   ```

   The expected response is a `400` error containing `this server runs no workflows`.

The setting leaves open runs alone. They keep going until they finish or until you end them. On Kubernetes, this command shows which ones remain, with their session and run IDs (use the earlier object names if the server values file has `earlierNames: true`):

```bash
kubectl -n cma-server exec deployment/cma-server -- /usr/local/bin/cma-server sched -config /etc/cma-server/config.yaml runs
```